**A Python `query()` loop that stops silently**

An `async for` loop over `query()` that finishes without raising, before all messages are answered, can mean the async generator feeding the Python Claude Agent SDK hit an exception. Getting the traceback takes a `try`/`except` around the generator's body that logs and re-raises:

```python
async def stream():
    try:
        yield build_message()  # your own code
    except Exception:
        logging.exception("stream raised")
        raise
```

The SDK's own record is an `ERROR`-level log line, sent to stderr when no logging is configured: `Prompt stream failed; closing stdin: <your exception's message>`.